Clear escalation paths are one of the safeguards that Anthropic's Zero Trust for AI agents guide sets out for defensive agents, which carry out automated security response. Their role is to ensure that humans remain informed and in control. The guide says automated responses should generate alerts for human review. It also says that high-impact responses should require human approval, even in cases where automated systems recommend them.